"Include examples or samples if possible" is advice from the workflow improvement planner, a Claude Academy use case for Claude.ai. Users who have an anonymized sample report, a template they currently use, or example data should mention it in the planning template and upload the files alongside it. Claude designs better solutions when it works from real artifacts, meaning the actual documents a process uses.